**Memo to finance: what the code execution tool provides and what it costs**

*Purpose.* Engineering plans to enable the Claude API's code execution tool for an internal analytics assistant. This memo explains what is being bought.

*What it is.* Code execution is a server-side tool. Claude writes code and runs it in a secure, sandboxed container on Anthropic's infrastructure, so our application executes none of that code itself. Enabling it takes one entry in the request's `tools` array, with `type` set to `code_execution_20260120` and `name` set to `code_execution`. No schema has to be written.

*What a container holds.* Each one is isolated and has 1 CPU, 5 GiB of RAM and 5 GiB of disk. It runs Python 3.11 and has no internet access.

*How long it lasts.* A container outlives the request that created it. It persists for 30 days, and later requests can reuse it, which lets an analyst's follow-up question work on files produced earlier.

*Price.* The allowance is 1,550 free hours per month, and it is granted per organization, so every team in our organization draws on the same pool. Hours beyond it cost $0.05 each. When code execution is used with the web search or web fetch tools, it is free.

| Monthly hours without web search or web fetch | Hours above 1,550 | Code execution charge |
| --- | --- | --- |
| 1,200 | 0 | $0.00 |
| 1,900 | 350 | $17.50 |
| 4,550 | 3,000 | $150.00 |

The table covers the code execution tool's hourly charge only.